**Trading a Chat + Claude Code seat between members without buying another**

When every Chat + Claude Code seat on a legacy Claude Enterprise plan is in use, one member can still hand theirs to a colleague on Chat, provided a seat is opened up first. Working in Organization settings > Members, unassign the current holder, give the colleague "Chat + Claude Code," and finish by setting the former holder to "Chat." No additional seat is purchased. The setting used for that first, seat-freeing step is "No seat assigned."